A research computing specialist at a university gets a ticket from a plant science lab. The lab wants Claude to look up BioRender templates and asks what kind of link joins the two services, so the request can be filed correctly.

The answer is a remote connector. The BioRender integration relies on Claude's ability to use remote connectors, and through it Claude searches BioRender's scientific templates, finds a user's BioRender files and drafts figures. An individual user opens BioRender in Claude's connectors directory, connects it and authenticates with a BioRender account. On a Claude Team or Enterprise plan, an Organization Owner adds it for the team under Organization settings > Connectors. The specialist should also note on the ticket that some workplaces need an admin to turn BioRender on first. BioRender's MCP Server Documentation has the technical details.